**I searched for a separate Python package for Anthropic's Google Cloud offering and came up empty. What am I missing?**

The client ships in the regular `anthropic` package, through an extra (an optional install group) called `google_cloud`. For Claude Models on Google Cloud (Anthropic managed), install it this way:

```bash
pip install -U "anthropic[google_cloud]"
```

Then construct the client, which is in beta:

```python
from anthropic import AnthropicGoogleCloud

client = AnthropicGoogleCloud()
```

From there you call it as you would `Anthropic()`, for example `client.messages.create(...)` or the methods under `client.beta.sessions.*`. The platform has feature limits, so confirm that a given feature is available there before depending on it. `AnthropicVertex` is a different client, meant for Google-operated Vertex AI.